Sofia teaches a fintech course and has completed the Deal Desk app from Anthropic's Claude Managed Agents workshop. She would like the research agent to review its fictitious companies every day without anyone starting it, and she finds its grading too lenient. The Deal Desk starter README offers a stretch idea for each. Scheduled deployments use `client.beta.deployments.create()` with a cron schedule, which re-runs the agent on a cadence; the README gives a daily portfolio re-evaluation as a good fit. For stricter grading, it suggests tightening the outcome rubric in `seed/outcomes/outcome-schema.json` and watching the grader get pickier. Both are extensions beyond the seven TODOs that make up the core workshop.